The Avanquest PDF API Extension is summarized on its Claude marketplace listing as an "MCP server for the Avanquest PDF API, offering scalable tools for PDF conversion, merging, compression, splitting, and advanced document processing automation." MCP stands for Model Context Protocol. The description of the tools as scalable is the listing's own claim about the plugin, which gives Claude Desktop access to the Avanquest PDF API.